p50, p90 and p99 are the three answers to "Which requests?" in the `/claude-api latency-optimize` workflow for Claude applications. p50, labeled "Typical", is the median: half of the requests are faster and half are slower. p90, labeled "Slow", concerns the slowest 1 in 10. p99, labeled "Slowest", concerns the slowest 1 in 100 and needs many tasks to measure reliably.